**My site restricts framing. I allowed `https://claude.ai`, but it's still blank inside my MCP App. What's missing?**

Probably the connector's sandbox host, the `claudemcpcontent.com` subdomain that serves your MCP App's view. A site that limits which pages can frame it has to allow two origins in the `frame-ancestors` directive of its `Content-Security-Policy` response header: `https://claude.ai` and that sandbox host. Browsers check the directive against every frame above the site, so omitting either entry stops it from loading.

```text
Content-Security-Policy: frame-ancestors https://c3d80a4ed901ee05b21755a88273b4a4.claudemcpcontent.com https://claude.ai
```

Replace `c3d80a4ed901ee05b21755a88273b4a4.claudemcpcontent.com` with your connector's own sandbox host. The header isn't enough alone: the `frameDomains` list that Claude reports to the view must also cover your site's origin.